**Q: Do we really have to choose between a mandatory sandbox and letting Claude use the iOS Simulator in Claude Code Desktop?**

No, you can have both. On Claude Desktop v5.1231.0 or later, setting both `sandbox.enabled: true` and `sandbox.allowUnsandboxedCommands: false` in managed settings turns Claude's simulator tools off. To turn them back on and still require the sandbox, set `allowMobileSimulatorToolsOutsideSandbox` to `true`.

Put it in each place where you set both `sandbox` keys. The desktop app checks claude.ai (server-managed settings) and the Mac (MDM profile or managed settings file) separately.

Understand the trade-off first: the build scripts and apps that Claude runs with the simulator tools run on the Mac outside the sandbox. The iOS Simulator pane is in public beta on macOS.